Several staff at a publishing house ask their organization owner, Devon, whether Claude may move content between their Word manuscripts and PowerPoint pitch decks. Devon wants to make that decision once for the organization.

On Team and Enterprise plans, organization owners control whether members can use Claude across Microsoft 365 apps, the capability that lets the Claude add-ins for Excel, PowerPoint, Word, and Outlook read from one app and change another. Devon goes to Organization settings, then Products, then Office Agents, and turns "Let Claude work across apps" on or off.

That organization setting is distinct from the similarly named toggle inside each add-in, "Let Claude work across files". The add-in toggle is per-device and defaults to off on Team and Enterprise plans, so members turn it on in each add-in's Settings.